"Building effective human-agent teams" is a beta offering in Claude Academy's AI Fluency collection, where it is listed under "Start here". It explores the benefits of moving from single-player AI to multiplayer AI, and it teaches learners how to prepare their team for that shift. The collection's other two starting points are "AI Fluency: Framework and foundations" and "AI capabilities and limitations".